Every Monday, a café owner has Claude Cowork check product listings on her wholesaler's site, which requires an account. She expected to type her password each week.

One sign-in is enough in the built-in browser, the browser that Claude Cowork opens in a side panel of the Claude Desktop app. She can sign in to sites as she goes, and Claude remembers those logins across Cowork sessions, so she doesn't have to sign in again next Monday.

The same persistence calls for care. Anything she signs in to inside the built-in browser is available to Claude in future Cowork sessions on that computer, and that includes later tasks unrelated to the wholesaler. She should be deliberate about which sites she signs in to there, especially sites that handle money or personal information.